**Who a member has shared a Plugin with**

When a member owns a Plugin, that owner can share it with a single member, with an RBAC (role-based access control) Group, or with everyone in the organization. To see those grants, with the latest at the top, call `GET /v1/organizations/plugins/{plugin_id}/shares` in the Claude API. The beta Organization reference names this operation List Plugin Shares.